**Q: Our GitHub Enterprise Server doesn't have a Merge queues permission at all. I take it that means we can't connect Claude Code?**

You can still connect it. If your GitHub Enterprise Server (GHES) instance lacks the Merge queues permission or the `merge_group` webhook event, don't use the guided setup to create the GitHub App. Use the manual setup instead, and omit both the permission and the event when you configure the app. The main features aren't affected: cloud sessions, Code Review, Claude Security, and plugin marketplaces all work without those two items. GHES support is available on Team and Enterprise plans, while Claude Security is in public beta for Enterprise plans.